**Q: I'm new to this. My project turns HTML into PDF reports and scrapes a few websites. Which MCP server would the Claude Code Setup plugin point me to?**

Puppeteer MCP. An MCP (Model Context Protocol) server connects Claude to an external tool or service, and the plugin's claude-automation-recommender skill lists Puppeteer MCP as best for headless browser automation and web scraping. Headless means the browser runs without a visible window.

The skill names three situations in which to recommend it. One is PDF generation from HTML, with report generation as the example. Another is web scraping, for data extraction. The last is headless testing in CI environments. Your project matches the first two.